Getting a customer's bug report in front of engineers, with a priority attached and reproduction steps pulled out, is one of the worked examples in the email-agent demo from anthropics/claude-agent-sdk-demos. The demo's Actions Specification (v2) models this job as an action template: a TypeScript file whose handler runs when the user clicks the action in chat. The file is `agent/custom_scripts/actions/forward-bugs-to-engineering.ts`. Its display name is "Forward Bug Reports to Engineering", its icon is 🐛, and the id in its `config` is `forward_bugs_to_engineering`.

```typescript
// agent/custom_scripts/actions/forward-bugs-to-engineering.ts
export const config: ActionTemplate = {
  id: "forward_bugs_to_engineering",
  // ...
};
```